Before approving any new software, a bookkeeper at a marketing agency wants to know how many subscriptions it will create. The account team has asked for a Claude plugin that handles unanswered GoHighLevel leads, and they mention that they may want other plugins from the same maker later.

The plugin in question is Lead Follow-Up for GoHighLevel, made by MakeBox. Its listing in the Claude marketplace answers the bookkeeper directly: "One MakeBox plan covers all the tools and all MakeBox plugins for GoHighLevel."

By that statement, the plan is shared in two ways. It covers the full set of MakeBox tools for GoHighLevel, which the listing counts at more than 700 actions, and it covers every MakeBox plugin for GoHighLevel. The bookkeeper can record a single MakeBox plan for the agency's GoHighLevel plugins.